Some deployments need upload rules that differ from those of `BetaLocalFilePolicy`, the file policy shipped with the Anthropic Python SDK's browser toolset (`browser_toolset_20260801`), which judges paths on the machine running the SDK. A custom policy is supported, and the path check does not have to be written from nothing: `beta_check_upload_path(path, roots)` is the function to build on. The custom policy implements `BetaFilePolicy`, which is the type that the toolset's `file_policy` option accepts.